# Annotated listing: matching TypeScript Agent SDK messages by `type` and `subtype`

Messages from `query()` in the TypeScript Agent SDK are identified in two ways. Some have a distinct `type`, while others share `type: "system"` and differ by `subtype`. The loop below handles three messages that show both patterns.

```typescript
import { query } from "@anthropic-ai/claude-agent-sdk";

for await (const message of query({ prompt: "Tidy up the README" })) {
  if (message.type === "rate_limit_event") {
    const { status, resetsAt, utilization } = message.rate_limit_info;
    console.log(status, resetsAt, utilization);
  } else if (message.type === "prompt_suggestion") {
    console.log(message.suggestion);
  } else if (message.type === "system" && message.subtype === "files_persisted") {
    for (const f of message.files) console.log(f.filename, f.file_id);
    for (const f of message.failed) console.log(f.filename, f.error);
    console.log(message.processed_at);
  }
}
```

**First branch: `SDKRateLimitEvent`.** The session sends it upon encountering a rate limit. `status` is always present and takes one of three values, `"allowed"`, `"allowed_warning"`, or `"rejected"`. The numbers `resetsAt` and `utilization` are optional, so either may log as `undefined`.

**Second branch: `SDKPromptSuggestionMessage`.** Its `suggestion` string is a prediction of what the user will type next. The call above doesn't enable `promptSuggestions`, and the message is emitted only when that is enabled. Even then it follows only those turns for which Claude Code generated a suggestion, and some turns receive none.

**Third branch: `SDKFilesPersistedEvent`.** This is the system message, so both `type` and `subtype` must be tested. It marks file checkpoints being persisted to disk. Entries in `files` pair a `filename` with a `file_id`, entries in `failed` pair a `filename` with an `error`, and `processed_at` is a string.

All three types also carry `uuid` and `session_id`.